A demand letter produced with the Litigation Legal plugin for Claude starts from a completed intake and depends on a checklist covering privilege, FRE 408, waiver and admission. The result comes as a .docx, accompanied by a post-send checklist and an offer to create a matter. The included tool responsible for this is demand-draft.